An architecture firm's IT lead, Oren, has three sets of agent instructions: one for estimates, one for drawings and one for schedules. He would like to hand over a single folder and have all three recognized separately.

Claude Managed Agents on Amazon Bedrock reads a sandbox skill folder, meaning a folder of skills for the session's sandbox, by a two-step rule. If the folder holds a `SKILL.md` file, it is one skill. Otherwise, each direct subfolder that holds a `SKILL.md` file is a skill.

Oren lays his folder out like this to get three skills:

```
firm-skills/
  estimates/SKILL.md
  drawings/SKILL.md
  schedules/SKILL.md
```

He keeps `SKILL.md` out of `firm-skills/` itself, since a file there would make the whole folder one skill. He also keeps each skill one level down, because the rule covers direct subfolders.